**Architecture decision record: sending Claude organization events to the SIEM**

**Status:** accepted.

**Problem.** The security team wants Claude activity in its SIEM (security information and event management system) on a continuing basis, loaded by code.

**Options considered**

1. *The audit log export in claude.ai.* Rejected. It is significantly narrower than the Compliance API, which is the interface to standardize on for ongoing programmatic use.
2. *The Claude Enterprise Analytics API or the Claude Code Analytics API.* Rejected. Both report aggregates, and a correlation rule needs individual events. These APIs answer a different question.
3. *The Claude Compliance API.* Chosen. It returns per-event records intended for security, legal, and compliance teams, starting with the Activity Feed at `GET /v1/compliance/activities`.

**Design work that follows**

- Select a pattern for consuming the feed.
- Plan how Claude events will be correlated inside the SIEM.
- Settle the retention approach.
- Include changes on the Security posture page, which the Compliance API can also bring into a SIEM and other security tools.

**Failure handling.** The collector job must expect the Compliance API's common error statuses: 400, 401, 403, 404, 409, 429, and the 5xx range. It records the status code with every failed request so that the cause can be looked up. The 429 case needs capacity planning, because all `/v1/compliance/*` endpoints share a limit of 600 requests per minute for each parent organization (for a standalone Claude Console organization, for each organization). Other jobs under the same parent organization draw on that same budget.

**Consequence.** Manual downloads of organization events are no longer the team's regular data path.